Priya runs platform engineering at a logistics firm. Her developers already sign in to Claude Code through a Claude apps gateway, the server configured by `gateway.yaml` that handles sign-in, inference routing and policy. Now the analysts want Claude Desktop, and Priya has started sketching a second server with its own login flow for them.

She doesn't need one. The same gateway serves both clients. In Claude Desktop's managed configuration, she sets `bootstrapUrl` to the gateway's `listen.public_url` followed by `/user/bootstrap`:

```text
<listen.public_url>/user/bootstrap
```

Claude Desktop works out the OAuth issuer from that URL, runs the same device-code sign-in against the gateway, and fetches its configuration from the response. The gateway server must run Claude Code v2.1.203 or later, and the policy matching each analyst must carry a `desktop` key, or the endpoint returns 404.